**Q: I called `resources/list` on an MCP server expecting to see its templated URIs like `weather://forecast/{city}/{date}`. Is that the wrong method?**

Yes, templates have their own method. In the Model Context Protocol (MCP), `resources/list` lists the available direct resources, meaning fixed URIs such as `calendar://events/2027-06`, and returns an array of resource descriptors.

To discover resource templates, which are parameterized URIs like the weather pattern you mentioned, call `resources/templates/list`. That method returns an array of resource template definitions, where you can find fields such as `uriTemplate`, `name`, `title`, `description` and `mimeType`. A client that wants to discover both kinds of resource uses both methods, one for each discovery pattern.